**Decision guide: which Zoom Apps SDK repository to open first**

The partner-built Zoom plugin for Claude, kept in Anthropic's knowledge-work-plugins repository, lists Zoom's official Zoom Apps SDK repositories, all hosted under github.com/zoom. The right starting point depends on what the app needs to do.

*If the goal is a first working app,* `zoomapps-sample-js` is the Hello World Zoom App, written in vanilla JavaScript. A developer who prefers a workshop format can use `zoomapps-workshop-sample`, the getting-started workshop.

*If the project uses React,* `zoomapps-advancedsample-react` is the advanced React sample.

*If only the SDK itself is needed,* the NPM package lives in `appssdk`.

*If the app targets a particular mode,* three samples apply:

- Collaborate Mode is shown by `zoomapps-texteditor-vuejs`, a text editor.
- Immersive Mode and the Layers API are covered by `zoomapps-customlayout-js`.
- Camera Mode combined with Immersive Mode appears in `zoomapps-cameramode-vuejs`.

Immersive Mode therefore has two examples, one paired with the Layers API and one paired with Camera Mode.

*If the app should be serverless,* `zoomapps-serverless-vuejs` shows a Zoom App running serverless on Firebase.

*If the app is a meeting bot or assistant,* the same group has two entries. The repository `meetingbot-recall-sample` is a meeting bot built with Recall.ai and Claude, while `arlo-meeting-assistant` is a meeting assistant powered by RTMS, Zoom's Real-Time Media Streams.

*If Claude belongs in chat instead,* the plugin's list files that sample under Team Chat & Chatbots: `zoom-chatbot-claude-sample` brings Anthropic's Claude into Zoom Team Chat.